Claude Cowork is presented by Anthropic to US K-12 teachers, as part of Claude for Teachers, as a way to cut down on repetitive work. A teacher sets a task up once, and Claude handles it on a schedule in Cowork. Anthropic's examples of such tasks are newsletters, lesson folders and resource lists.